Two Claude products other than Claude Code and Cowork can be switched on by an Owner in Organization settings after a Claude Enterprise organization applies the HIPAA configuration to Claude Code (local mode) and Claude Cowork (local mode). They are Claude Design, at claude.ai/design, and the beta product Claude Science, and both start off. Neither is covered by Anthropic's Business Associate Agreement (BAA). A third product, the one that works in Slack, is also uncovered and is unavailable under the configuration: Claude Tag.